**Finding which interval a usage row belongs to**

In the Claude API's legacy token usage report for Claude Enterprise plans, the time period of a usage row comes from the bucket that contains it. A bucket states its inclusive beginning in `starting_at` and its exclusive end in `ending_at`, and it holds its usage rows in an array called `results`. The buckets themselves are the elements of the `data` array returned by `GET /v1/organizations/analytics/usage_report`. Calling it takes an API key with the `read:analytics` scope, and `GET /v1/organizations/analytics/usage` is the endpoint meant for new integrations.